Adding an artifact to a Claude profile makes that artifact public, and this holds even when the profile itself is set to private. Other people can open it, make their own copy, and put that copy on their own profiles. A copy may say that it's based on yours. Removing the artifact or switching your profile to private later doesn't necessarily undo this, because copies that others made may remain. Claude profiles are in beta on Ultra plans, and adding artifacts is an Ultra plan feature.